A startup founder has written down what he wants in his morning summary. He worries that an agent running while he sleeps could rewrite those wishes, or keep using an old version after he changes them.

The daily-brief quickstart in the `anthropics/claude-quickstarts` repository, which runs as a Claude Managed Agents scheduled deployment, keeps the reader's preferences in their own memory store, one that the agent reads every run and cannot edit. The file `agents/daily-brief/deployment.md` attaches it like this:

```yaml
resources:
  - path: ./memory_store_preferences.yaml
    access: read_only
    instructions: The reader's preferences. Re-read them every run. Never write here.
```

The `read_only` access level covers his first worry. The `instructions` tell the agent three things: the store holds the reader's preferences, it should re-read them every run, and it should never write there. Re-reading each run addresses the second worry.